**Q: What counts in favor of a software invention on § 101 in the invention-intake screen?**

The `/ip-legal:invention-intake` skill, in the ip-legal plugin of Anthropic's claude-for-legal repository, lists three green flags (✓) for software and AI inventions on its subject-matter eligibility screen. The first is a technical improvement to the computer itself, such as a new architecture, a new training technique, a new hardware/software interface or a new security mechanism. The second is specific technical means rather than just results. The third is an improvement to a technical field, for example image processing, compression, cryptography or robotics, with the technical means described. A ✓ does not mean the invention is patentable; the skill never draws that conclusion.